The web search tool in a Claude API request follows three steps. First, the model (`claude-opus-5-6`, for example) determines from the prompt when a search is needed. Second, the API itself runs the searches and hands the results to the model, and this exchange can happen several times before the request finishes. Third, the model ends its turn with a final response that cites its sources.